**The Speed option in the Claude Console Group by menu**

**Speed** is a choice in the **Group by** menu on the Usage and Cost pages of the Claude Console. Selecting it splits Claude Code fast mode usage, the faster and higher-priced configuration, from usage at standard speed. Console organizations pay for fast mode along with the rest of their API usage, and this grouping isolates that portion. The option is visible only if the chosen date range contains some fast mode usage.